**Allow "Always allow" for connector tools in Cowork**

Allow "Always allow" for connector tools is a separate Cowork organization setting that gates write-capable connector tools. It is off by default. In a Claude Enterprise organization, until it is turned on, "Allow for all tasks" stays grayed out in Cowork regardless of custom role grants and tool policies, and previously saved always-allow preferences aren't honored. Read-only tools are exempt only when the connector annotates them as read-only, which most custom connectors don't do.